**Can I disable thinking on a Claude fallback credit retry if the original never set it?**

*The refused call had no `thinking` field at all. I want it explicitly off for the fallback model. Mismatch?*

It's permitted. In the Claude API's fallback credit beta, a retry on a fallback model redeems a refusal's token, and `thinking` normally has to match the refused request. When that request left `thinking` out, the retry can include this:

```json
"thinking": {"type": "disabled"}
```

There is one exception. A token from a request with `server-side-fallback-2026-07-01` lets the retry omit certain fields, such as `output_config.task_budget`, when the fallback model rejects their value. If your retry leaves out a field under that rule, it can't also send `{"type": "disabled"}`.